`name` and `description` are the only required frontmatter fields in a Claude Code subagent file. A subagent is a specialized assistant that works in its own context window. The `name` is a unique identifier of up to 256 characters, and the filename may differ from it. Hooks receive it as `agent_type`. It can't contain `:`, because that character is reserved for plugin-scoped identifiers such as `my-plugin:reviewer`. The `description` states when Claude should delegate to this subagent.

```yaml
---
name: code-reviewer
description: Reviews code for quality and best practices
---
```